**Q: Follow-ups keep getting lost on our team. With the Rootly plugin for Claude, can I note one against an incident from the terminal?**

Yes. The Rootly plugin includes `action`, which manages incident action items from the terminal and is meant for capturing follow-ups. It has two subcommands:

```
list
add <incident> "<summary>"
```

`list` shows your own open action items, and it is the default, so it is what you get when you give `action` no subcommand. `add` creates an action item on an incident. You supply the incident in place of `<incident>` and put a summary of the follow-up inside the quotation marks.